**`BetaMessageThreadCreateParams` and `BetaMessageThreadSendParams` (Go)**

`anthropic.BetaMessageThreadCreateParams` and `anthropic.BetaMessageThreadSendParams` are the two parameter types of the message thread helper in `github.com/anthropics/anthropic-sdk-go/v2`, v2.2.0 or later. The first goes to `client.Beta.Messages.NewThread`, which creates the helper. The second goes to `thread.Send`, together with a context, once per turn. Message threads are a beta Claude Messages API feature in which the server keeps the conversation for a short time and later requests upload only new messages.

```go
thread := client.Beta.Messages.NewThread(anthropic.BetaMessageThreadCreateParams{...})
thread.Send(ctx, anthropic.BetaMessageThreadSendParams{...})
```